Two services at a dance studio chain call Claude: a PHP site that writes class descriptions and a Java job that drafts instructor schedules. Both print trace records to their logs, and nobody reads them there. The team wants those records in the monitoring dashboard it uses for everything else.

With the Anthropic SDK's OpenTelemetry support, the SDK emits spans, one per request, inside the application, and the application's exporter is what sends them onward. To change the destination, each service replaces its console exporter with an OTLP exporter that points to the observability platform.

The steps for each language are in the OpenTelemetry documentation. The PHP developer follows the PHP exporters page at https://opentelemetry.io/docs/languages/php/exporters/. For Java, the relevant page covers SDK configuration instead: https://opentelemetry.io/docs/languages/java/configuration/. Python, TypeScript, .NET, Go, Ruby and Rust each have an exporters page as well.